**Q: I'm new to this. What's the easiest way to get sentry-autofix set up, and what happens when I run it?**

Use the guided setup of the sentry-autofix quickstart (Claude Managed Agents, in anthropics/claude-quickstarts):

```bash
cd managed-agents/sentry-autofix
./start.sh
```

`start.sh` installs or updates Sentry's Agent Plugin for Claude Code at project scope, which `.claude/settings.json` records. It then starts Claude with the walkthrough in `CLAUDE.md`. The plugin gives the setup conversation an authenticated Sentry MCP connection. Through it, Claude lists your Sentry organizations and projects for you to choose from, and later finds the short ID of the demo issue. Claude Code has to be installed first, since the guided setup runs inside it.